Choosing where to put a Claude Code hook comes down to who should get it. A hook that teammates share through the repository goes in the project's `.claude/settings.json`, which can be committed. One that is yours alone within that project belongs in `.claude/settings.local.json`, a file that gets gitignored when Claude Code saves a setting to it. For something you want in every project on your own machine, use `~/.claude/settings.json`, which is not shareable. Hooks for a whole organization come from managed policy settings, which admins control.